Reviewing a colleague's model, an equity research associate named Wei finds a typed-in revenue figure and has no idea where it came from or how old it is.

The `xlsx` skill in the Excel demo of Anthropic's claude-agent-sdk-demos repository requires Claude to document hardcodes, the values typed directly into a financial model. The note goes in a comment, or in cells beside the value if it is at the end of a table. The format is:

```
Source: [System/Document], [Date], [Specific Reference], [URL if applicable]
```

Two of the skill's examples show it filled in:

```
Source: Company 10-K, FY2024, Page 45, Revenue Note, [SEC EDGAR URL]
Source: FactSet, 8/20/2025, Consensus Estimates Screen
```

The second has no URL, since that part is included only if applicable. A note like the first would give Wei the document, period and page to check.